Teams building on Claude face a balancing problem: an application has to keep up with a model whose intelligence keeps evolving, while weighing latency and cost. Anthropic's advice came as three patterns. Use what Claude already knows, ask what you can stop doing, and carefully set boundaries with the harness, meaning the scaffolding of software that surrounds the model. These recommendations appeared on April 2, 2026, in the Claude Platform article titled "Agent Harness Design: 3 Patterns for Harnessing Claude's Intelligence".